If a refactor spans several files and you want to see the approach while the code is still untouched, ask Claude Code for a plan and tell it to hold off on editing. The wording that does this is `list the files you would change, but don't edit anything yet`, added after the planning request, such as one about making a payment module support multiple currencies. In the Claude Code prompt library, this pattern appears as "Plan a multi-file change before touching code".